`input.target` and other nested values inside a member's `input` are shared with the message history in the Anthropic TypeScript SDK's beta browser toolset, `browser_toolset_20260801`. A driver that needs a different value replaces the nested value and never edits it in place. A second rule covers recursive merging of `input` into another object: the merge must skip the keys `__proto__`, `constructor` and `prototype`, because those reach the driver just as the model sent them.